**Do I have to write my own instructions for a customer who wants to hold an encryption key under EFS, or is there something ready-made?**

A template exists: `customer-key-setup.md`. As the platform, meaning the company that serves the customer through Claude Platform with Enterprise Frontier Safeguards (EFS), you copy or download it, fill in its placeholders, add where the details should go, and send it on.

The file walks the customer through creating a new key in their own cloud account, with a part each for AWS KMS, Google Cloud KMS and Azure Key Vault. When the key exists, the customer sends its details back to you. You then register the key with Anthropic, which uses it to encrypt certain data at rest. This step is optional for a customer-held bucket.